An organization on Claude Enterprise may prefer to work with its Claude analytics in its own tools. It can pull daily activity per member as data, and, as a beta capability, usage and cost broken down by day, product, model, or group. Nobody except the Primary Owner is able to enable this or create the key it uses. The interface that supplies the data is the Analytics API.